Priya runs a six-person events team that plans conferences almost entirely in one Slack channel. She is the only one who uses an AI assistant, and she does it alone in a browser tab. By the time she has an answer, the channel has moved on by forty messages and the venue has changed.

Claude Tag fits her situation. It lets a team add Claude to a channel in a team workspace like Slack. Once added, Claude follows along in that channel and can keep up with the whole team in real time, so it is present for the conversation as it happens. Priya's step is to add Claude to the planning channel and have people tag it there when they need something. Claude Tag is available for Team and Enterprise accounts, so her company needs one of those.